**Q: Why not just hide the Zoom Meeting SDK elements I don't want with a bit of CSS?**

It can sometimes work, but the Zoom plugin for Claude advises against using CSS hacks as a primary strategy. Its Component View UI customization reference acknowledges that CSS selectors can sometimes hide elements, then lists three drawbacks:

- The approach is fragile.
- It can break accessibility or flow.
- It may violate intended product behavior.

The reference says to use the official customization options first. In Component View, the npm version of the Zoom Meeting SDK for Web, those options are passed through `client.init({ customize: { ... } })`. One example is `customize.meetingInfo`, which controls the meeting info fields that the SDK UI displays.